**A failed upgrade left no migration log**

Suppose an upgrade of self-hosted Claude Managed Agents fails on Kubernetes and the log of its database schema migration is no longer there. This can happen because the log may vanish after the migration's Job gives up retrying. Run `helm upgrade` a second time and print the log during Helm's wait. The same timing holds for any upgrade or rollback: the reliable window for the migration log is the period before `helm upgrade` returns.